**Q: We run a long-only fund and reporting eats a big part of every quarter. What does Claude for Financial Services do for asset managers, and what does it work from?**

It works from your holdings data. Using that data, Anthropic's Claude for Financial Services generates IC memos (investment committee memos), performance decks, portfolio reviews, and portfolio attribution for asset management teams. Claude's part is to synthesize the positions and the attribution into those documents. The investment thesis is shaped by your team, not by Claude: Anthropic describes the arrangement as Claude synthesizing positions and attribution while the asset managers shape the thesis.